Thinking tokens on Claude Sonnet 5.5 are counted against `max_tokens`, the limit on a response's output, whether or not the thinking content is returned to the caller. A limit that was sized for a request without thinking can therefore be too small, and the reply can be cut off. Choose a value with room for the model's thinking plus the length of reply you expect.